To see how a model handles real-world, economically valuable tasks, an evaluation can collect the deliverable it produces and score that against a rubric for the task. Anthropic used a benchmark of this kind, covering knowledge work, among its cost and quality measurements for Claude Platform. OpenAI published it in 2025 under the name GDPval, with the title "GDPval: Evaluating AI Model Performance on Real-World Economically Valuable Tasks."